Priya administers Claude Tag for her company and wants to check how one stored login for an internal service is set up. She hesitates to run the call on a shared screen, in case the response prints the token itself.

The call she needs is Get Bundle Credential, part of the beta Claude Tag organization API in the Claude API. It fetches a single credential that belongs to a Bundle, where a credential is a secret the Bundle holds for an outside service:

```
GET /v1/organizations/claude_tag/bundles/{bundle_id}/credentials/{credential_id}
```

The endpoint never returns the secret, so Priya can read the credential's settings without the token appearing. For the same reason, it cannot help her recover a lost token value.